**Telling a growing complaint from a stable one**

Suppose one complaint has stayed level for months while another appeared 5 times three months ago and 40 times last month. Separating the two requires knowing how fast each count is changing as well as how large it is. When the Claude app organizes user feedback into a spreadsheet workbook, it records both the absolute counts and the rate of change in the workbook's trend analysis.